The warm pool of the `cma-sandboxes` Helm chart is a set of pods kept ready for new Claude Managed Agents (beta) sessions on your Kubernetes cluster. Its size comes from the chart's `sandbox.warmPoolSize` setting, and the default is two pods. Google Kubernetes Engine (GKE) is the exception, because the chart does not keep these ready pods there.